The `termination-review` skill in Anthropic's employment-legal plugin, from the claude-for-legal repository, names seven high-risk flags in the brief it gives a non-lawyer to bring to an attorney. They are recent complaint, protected leave, protected class plus timing, whistleblower, thin documentation, comparator, and contract or handbook promise. The brief is to include every one of these flags that the review surfaced, each with detail.